**I thought passing two strings to Voyage AI's `embed()` would merge them into one vector. Is that how it works?**

No, each text gets its own vector. Here is the call with the `voyageai` Python package and the `voyage-4` model:

```python
import voyageai

vo = voyageai.Client()
texts = ["Sample text 1", "Sample text 2"]

result = vo.embed(texts, model="voyage-4", input_type="document")
print(result.embeddings[0])
print(result.embeddings[1])
```

`result.embeddings` is a list with two entries. The entry at index 0 is the embedding for "Sample text 1", and the entry at index 1 is the embedding for "Sample text 2". Both vectors contain 1024 floating-point numbers, which is the default dimension for `voyage-4`. Beyond the arguments shown, `embed()` accepts a few others, and MongoDB's documentation has more information on the Python package.